**Design note: one settings form for three Claude Code apps**

**Goal.** Our Claude Code mod draws a small settings form in `Pane`, a render site available in the terminal, the Desktop app, and the VS Code extension. The `ui.render` hook returns the form as a tree whose building blocks are elements: `Box` for layout, `Text` for captions, `Input` and `Select` for values, and an `Svg` preview.

**Constraint.** When the VS Code extension meets a prop that it ignores, it draws the element as though the prop were absent. Nothing the user needs can depend on such a prop.

**Layout.** We arrange the form without `position` and its `top`, `left`, `right`, and `bottom` offsets, because a `Box` in VS Code ignores them. The same goes for `alignSelf`. `borderDimColor` and `hover` are ignored on a `Box` there too, so we treat them as decoration and convey no state through them.

**Captions and numbers.** `size`, `mono`, and `tabular` on a `Text` are ignored by two of our three targets, the terminal and VS Code. Headings must be recognizable from their wording and order. VS Code also drops `hover` on a `Text`.

**Fields.** We can set `autoFocus` on the first `Input`, but the extension ignores it on `Input` and on `Select`, so the instructions never assume that a field already has focus. An `Input` also loses `rows` in VS Code.

**Preview.** `isInteractive` has no effect on an `Svg` in the extension. Every setting is therefore reachable through an `Input` or a `Select`, and the preview only illustrates the result.